Some rows in a Claude Code usage export name a key where others show an email address. Those rows come from people who authenticated Claude Code with an API key instead of OAuth. A Python helper that labels either kind of record might read:

```python
actor = record["actor"]
label = actor["api_key_name"] if actor["type"] == "api_actor" else actor["email_address"]
```

Here `record` is one entry of the `data` array returned by the Claude Code Analytics API, which classifies key-based usage as `api_actor`.